In `create-settings-command.md`, an example command from Anthropic's plugin-dev toolkit for Claude Code, the input to the AskUserQuestion tool is a JSON object holding a `questions` array. Each question has `question`, `header`, `multiSelect` and `options`. A `multiSelect` value of false means a single choice, and every entry in `options` has a `label` and a `description`. The example's first question, shown alone in the array, looks like this:

```json
{
  "questions": [
    {
      "question": "Enable plugin for this project?",
      "header": "Enable Plugin",
      "multiSelect": false,
      "options": [
        {
          "label": "Yes",
          "description": "Plugin will be active"
        },
        {
          "label": "No",
          "description": "Plugin will be disabled"
        }
      ]
    }
  ]
}
```